Three analysts built different tabs of the same company forecast, and their team lead, Amara, finds the merged file hard to follow. She wants to know whether it is organized consistently.

The structural review in the audit-xls skill answers that. The skill comes with the earnings-reviewer plugin in Anthropic's anthropics/financial-services repository, and this review runs only at model scope, the audit of the whole workbook.

It makes five checks. Inputs should be clearly separated from calculations. A color convention should be applied consistently: blue for inputs, black for formulas and green for links, or whatever scheme the model uses, so Amara's house colors are acceptable. Tabs should flow in a logical order: Assumptions → IS → BS → CF → Valuation, where IS is the income statement, BS the balance sheet and CF the cash flow statement. Date headers should be consistent across all tabs, and so should units (thousands vs millions vs actuals).